An engineering firm's document tool does two very different things: it tags incoming drawings by project, and it reconciles conflicting specifications across hundreds of pages. On the previous model the developer ran both at the top setting, fearing quality would slip otherwise.

With Claude Fable 5, the effort setting, which trades intelligence against latency and cost, can be matched to each job. The reconciliation is the kind of capability-sensitive workload that `xhigh` is meant for. Tagging is routine work, which suits `medium` or `low`. The old fear carries less weight now, because lower effort settings on Claude Fable 5 still perform well and often exceed what prior models delivered at `xhigh`. Tasks that fall between the two extremes stay at `high`, the default for most work.